**Q: I believe Zoom Docs has just one upload endpoint, shared between imports and attachments. Is that accurate?**

It is. The File Uploads tag of the Zoom Docs API holds exactly one operation, according to the Zoom plugin's endpoint reference in Anthropic's knowledge-work-plugins repository. That operation is a POST to `/docs/file_uploads`, and it creates a file upload for docs import or attachments. Its operation ID spells out the same purpose: `Uploadfilefordocsimportorattachments`.

```
POST https://api.zoom.us/v2/docs/file_uploads
```

Note the underscore in `file_uploads`. Because Zoom Docs scope names are defined per operation, look up the exact scopes on this operation's Zoom API Hub page before implementing it.